Editors at a live sports-scores site file layout bugs during matches and expect a fix within minutes. The developer is thinking of letting the coding agent check its plan with a stronger model, and has so far estimated only the money.

The design is an advisor pairing, in which an executor model does the work and consults an advisor model. It costs time as well, and the delay comes from the consultations themselves. In Anthropic's internal agentic-coding benchmark, where a Claude Opus 5.5 executor at `high` effort consulted Claude Fable 5.1, they came to about one or two extra frontier-model calls per task. Each call sat on the task's critical path, so the task finished later by the length of the call.

Her response-time estimate should include those calls. The alternative to time against it is Claude Opus 5.5 alone, which makes no consultations.